**Q: Do I need to allowlist every package registry by hand before Claude Tag can install dependencies?**

Usually not, in an Anthropic-hosted environment. Each channel has an environment, the compute configuration its sessions run in, and the environment carries its own network access setting. That setting starts at the **Limited access** level, which covers common package registries, so those registries are usually already reachable without a domain entry. Requests to hosts the environment allows pass with no credential attached.

For a host that **Limited access** doesn't cover, add a domain entry (an allowlisted hostname) if it's called without a key, or a connector if it needs a credential. A self-hosted Agent Proxy differs: apart from a few cases, it refuses hosts that no domain entry or connector allows.